User confirmation is required for every merge and every publish under one skill in Claude's Voiceflow plugin: the skill tells Claude to hold each such action until the user has confirmed it. The same skill handles other environment work in Voiceflow, namely resolving aliases and drafts, cloning environments and comparing changes. Its name in the claude.com plugin listing is voiceflow-environments.